Priya maintains a small inventory service written in Go for a chain of bicycle shops. She wants the service to ask Claude questions, and her first plan is to assemble HTTP requests by hand and write her own structs for the replies. Before starting, she checks whether Anthropic already offers something for her language.

It does. The Anthropic SDK for Go is the library that provides access to the Claude API from Go applications, and its code lives in the repository `anthropics/anthropic-sdk-go`. Because her service is already a Go program, she can import the library and call the Claude API through it:

```go
import (
	"github.com/anthropics/anthropic-sdk-go/v2" // imported as anthropic
)
```

The full documentation for the Go SDK is published at platform.claude.com/docs/en/api/sdks/go, and the package also has a Go Reference entry on pkg.go.dev.